An automation for a tax-question chatbot starts the eval in the background and, on the very next line, rebuilds the results page. The newest version's score looks different each time the page is rebuilt.

The build is racing the eval. In the `/claude-api hillclimb` loop, the runner appends results case by case, and the HTML report builder scores each variant, meaning one tried version of the Claude app, from whatever is on disk. Started mid-run, it produces a row for the current variant that covers only the cases finished so far.

The fix is ordering: launch the runner, wait for it to exit, and only then run `build-report.mjs` (or `build-report-lite.mjs` when the full viewer is absent) on `.claude/hillclimb/<flow>/`. A report built from a partial run should not be published, whichever builder made it.